To settle an auto claim during a live call, the desk assistant in the desk_agent eval works through numbered steps in order: after coverage and repair cost come the deductible, towing and rental, the amounts, a fraud score and finally a verdict, numbered 9.6 through 9.10. These steps belong to a fictional policy manual from the invented insurer Acme Insurance, placed in the assistant's system prompt. The eval supports the latency cookbook in anthropics/claude-cookbooks, and the procedure is the manual's Section 9, "Desk Settlement Procedure (Live Calls)".